One or two meaningful parameters fixed, with flexibility kept, is the test a researcher applies at the end of one phase of the Bio-Research plugin's scientific-problem-selection workflow, and a plan that turns out too rigid is to be adjusted. By then the researcher should hold a family of related projects (the project ensemble), a flexibility matrix covering contingencies, a strategic rationale for each fixed or floating choice, and a full inventory of parameters. These are the outputs of Skill 4, the Parameter Strategy phase of Anthropic's workflow.